Where does the approval setting go? The developer of a flashcard app for language learners tried to find a top-level option on the agent that maintains the card decks. With Claude Managed Agents in the Ruby SDK, the setting sits inside the `tools` entry whose type is `agent_toolset_20260401`, under `default_config`:

```ruby
agent = client.beta.agents.create(
  name: "Deck Maintainer",
  model: :"claude-opus-5-6",
  system_: "You tidy flashcard deck files.",
  tools: [{
    type: "agent_toolset_20260401",
    default_config: {permission_policy: {type: "auto"}},
    configs: [
      {name: "web_fetch", enabled: false},
      {name: "web_search", enabled: false}
    ]
  }]
)
```

Choosing the `auto` permission policy brings a second job. A tool call can now pause for approval, so the app needs an event loop on the session's stream that answers each paused call. When decks are tidied with no one watching, the loop answers `deny`, and it never answers `allow` to every paused call.